# How to Connect the Cloudinary Plugin for Claude and Make First Requests

**Step 1: Install the plugin.** Installation of the Cloudinary plugin comes before any account connection.

**Step 2: Authorize via OAuth.** After installing, authorize through OAuth to connect your Cloudinary account.

**Step 3: Set up Mediaflows separately.** Mediaflows is the name for Cloudinary's automated media workflows, and its server is the exception to the OAuth step because it requires manual API key setup. It is one of five MCP servers that the plugin connects. The other four cover asset management, environment configuration, structured metadata, and AI-powered image and video analysis.

**Step 4: Ask Claude to perform a task.** The plugin's marketplace listing offers six sample requests. Three of them concern uploading an image, generating a URL and analyzing a photo:

- "Upload this image to my Cloudinary account"
- "Generate a transformation URL that crops to 400x300 with face detection and auto quality"
- "Analyze this product photo and suggest optimizations"

The remaining three concern editing an image, looking up documentation and automating a workflow:

- "Remove the background from my hero image and replace it with a gradient"
- "Show me the Cloudinary docs for video transcoding options"
- "Set up a Mediaflow to auto-optimize images on upload"

The last of these requests involves Mediaflows, the server whose manual API key setup is described in step 3.